**Telling a tool request from a text reply**

Two responses from Claude Haiku 5.5 show how a tool request looks next to an ordinary answer. The conversational reply about a meal contained a text block and no tool call, and it finished with `'end_turn'`. The request for a calculator finished with `'tool_use'` and carried a block of type `'tool_use'` with an id, the name `calculator` and the input values, which the Anthropic Python SDK printed as a `ToolUseBlock`. Both were Messages API responses in the Claude Cookbook notebook "Tool choice" (published May 15, 2024), and the field holding those values is `stop_reason`.